**Running a Claude Code skill directly**

To have Claude Code run a skill outright, instead of leaving Claude to judge whether a run was requested, a user has to put the skill's name in the right place. A name that follows ordinary text grants permission but starts nothing directly. The position that triggers a direct run is the start of the message, written as a slash followed by the skill name, for example `/deploy staging` for a skill called `deploy`.